The Meeting SDK macOS 5-Minute Preflight Runbook is the file `partner-built/zoom-plugin/skills/meeting-sdk/macos/RUNBOOK.md` in the anthropics/knowledge-work-plugins GitHub repository. It belongs to the `meeting-sdk/macos` skill of the partner-built Zoom plugin, a Claude plugin for planning, building and debugging Zoom integrations. The runbook is meant to be used before deep debugging of a Zoom Meeting SDK integration on macOS. It describes itself as an operational convention that is recommended, not as a required skill file, and it names `SKILL.md` as the skill's entrypoint.